**Finding a Zoom Video SDK for Web sample by need**

Six official repositories under github.com/zoom give sample code for the Zoom Video SDK for Web, as listed by the Zoom plugin's video-sdk/web skill. For an auth endpoint, the repository is `videosdk-auth-endpoint-sample`. Next.js developers have `videosdk-nextjs-quickstart`, and Vue/Nuxt developers have `videosdk-vue-nuxt-quickstart`. The React SDK lives in `videosdk-react`, while the UI Toolkit is shown in `videosdk-zoom-ui-toolkit-react-sample`. The general web sample is `videosdk-web-sample`.